**Q: My parser reads `model.effort` from the created agent as a string, because that's how I sent it. Isn't the response the same shape as the request?**

Not for this field. With Create Agent (`POST /v1/agents`, Claude API Managed Agents beta, header `anthropic-beta: managed-agents-2026-04-01`), the example request sends effort as a plain string:

```json
"model": {"id": "claude-opus-5-5", "effort": "high", "speed": "standard"}
```

The sample response wraps it in an object with a `type` field:

```json
"model": {
  "id": "claude-opus-5-5",
  "effort": {"type": "low"},
  "inference_geo": "inference_geo",
  "speed": "standard"
}
```

Read the level from `model.effort.type`. The returned `model` object also carries `id`, `inference_geo` and `speed`. Use the sample for its shape, since its `low` value doesn't match the `high` in the example request.